Birdwatchers in the field use a chat app to narrow down sightings. Its summarizing loop works, but the team wants two refinements: the most recent descriptions of a bird should stay verbatim, and nobody should wait on a summary while the bird is still in view.

The loop is on-demand compaction, a Messages API beta on select models (header `compact-2026-09-04`), where a request with the `compaction` parameter returns a summary block that replaces earlier messages. Two variations match the two wishes. Compaction that keeps recent turns leaves the last turns word for word. Compaction in the background lets the conversation go on while the summary is being written. The app does not have to pick one, because they can be combined.

One more check applies if the app sends thinking blocks back to Claude: with either variation, how compaction interacts with preserved thinking becomes relevant.